To be sure that a Linked billing customer's OAuth access token is the only credential on a Claude API request, pass the token to the Anthropic SDK client when building it. A client set up this way does not send the API key, even in a process where `ANTHROPIC_API_KEY` has a value. That matters for an agent's sandbox or a single-tenant deployment, where the token limits billing to one customer. Linked billing is part of Claude Platform OAuth, currently a beta service.